Getting the same numbers as the BI tool, with joins, grain and filters already built in, is the reason Anthropic routes every data question that Claude handles through a governed semantic layer first. Claude may turn to raw SQL, guided by reference docs, only once it has been shown that this governed path does not cover the request. Anthropic wrote this default-and-fallback rule into its main warehouse skill, whose skeleton appears in the appendix of "How Anthropic enables self-service data analytics with Claude" from June 3, 2026.